The `auto` permission policy in Claude Managed Agents (beta) can still pause a tool call. When no determination is reached for a call, its event has `evaluated_permission: "ask"` and the call waits for the client's decision, the same way calls under `always_ask` wait. A TypeScript client for an agent whose toolset is configured as below therefore needs code that sends `user.tool_confirmation`. If nobody is watching the run, that code should answer `deny`.

```typescript
{
  type: "agent_toolset_20260401",
  default_config: { enabled: true, permission_policy: { type: "auto" } },
}
```